**Five mistaken assumptions about Claude Tag domain entries**

Domain entries are the allow and block rules for hosts in a Claude Tag Bundle, managed through the Claude Tag API (beta, Claude Enterprise organizations only). Each assumption below is followed by the actual behavior.

**"An entry applies wherever Claude runs."** Entries rely on Agent Proxy, the network layer that carries Claude's requests. A self-hosted environment might route around it, in which case the entries might not control that traffic.

**"Blocking a host treats all credentials alike."** A block on port 443 in any of your Bundles makes an attempt to add a credential for that host fail. Credentials already in place are handled under the order of precedence, the ranking used when several entries or credentials match a request.

**"Any Enterprise organization can create and edit entries."** Organizations with restricted changes can do neither. Those that store data outside the US are included.

**"Flipping allow to block is as small as adding a method."** An ordinary update suits a change in which requests the entry matches, such as one more HTTP method. Switching the entry between allow and block, in either direction, calls for more fields.

**"Deleting an entry leaves its hosts unreachable."** After a deletion, the outcome depends on the surviving entries, the credentials, and the environment, which is the sandbox that Claude works in. Claude may end up with more access than it had while the entry existed.